**What comes back after a bucket is registered**

HTTP 200 from the Claude API's beta endpoint `POST /v1/organizations/external_storage` (sent with `anthropic-beta: efs-2026-10-01`) means that the bucket was saved but not yet verified:

```json
"status": {"type": "pending_configuration"}
```

Alongside the status, the body holds `created_at`, `updated_at`, `display_name`, `provider_config`, `setup_template_version`, `user_profile_id` and an `id` such as `estrg_01SDCCSbTxrXDpWc1phhtcfK`. The exception is `aws` storage through Claude Platform on AWS, whose ID is the bucket ARN, `arn:<partition>:s3:::<bucket_name>`. The object's `type` is `external_storage`.